**A Claude Code skill shows the command instead of its output**

If Claude receives a skill's shell command as literal text, check the character just before the exclamation mark. In the line below, `!` is attached to `=`, so Claude Code leaves the text as written and executes nothing:

```markdown
KEY=!`cmd`
```

Moving the placeholder to the beginning of a line, or putting whitespace directly in front of `!`, makes Claude Code recognize it. That placement rule governs the inline form of dynamic context injection, `` !`<command>` ``, in Claude Code skills.